**Display rules for a Compliance API transcript viewer**

These rules specify an internal web page that renders Claude Enterprise session transcripts. *Local* means a session on a user's machine; *remote* means one in the cloud.

**Rule 1: Render conversation turns as text.** User prompts arrive as `text` blocks and assistant responses as text output only, in both session types.

**Rule 2: Warn that tool data may be cut short.** By default, each `tool_use` input and each `text` entry in a `tool_result` stops at 10,000 bytes; up to about 1 MiB each is available on request. In a local transcript, a long source file that Claude read through a tool is clipped by the same limit.

**Rule 3: Treat non-text content according to session type.** A local transcript marks the position of every image, PDF, or other binary or structured block with a placeholder `text` block, for example `[image content not shown]`, whose `truncated` value is `true`. A remote transcript drops non-text blocks, so nothing marks the spot.

**Rule 4: Look inside tool calls for files and artifacts.** File names show up in tool-call inputs and outputs. Generated artifact content sits inside tool-call inputs.

**Rule 5: Do not promise a skill badge on local sessions.** Skill content is present in remote transcripts. Locally, it is present when the client sends it as message content, and nothing separates it from other user text.

**Rule 6: Leave out panels that have no data.** Neither transcript type contains thinking blocks, raw file bytes, token usage, cost, or latency. A cost figure needs the Claude Enterprise Analytics API, which provides token usage and cost.